**I started Claude Code at the root of a monorepo, and one package has its own skills, commands and subagents. Can I pull them in without restarting?**

Yes, on Claude Code v2.1.257 or later. Run `/add-dir` with the path of that subdirectory:

```text
/add-dir packages/billing
```

The package is already inside your primary working directory, which is the directory the session is based in, by default the one where you launched it. Claude Code therefore doesn't add a working directory. It loads the subdirectory's skills, commands and subagents, and they stay available for the rest of the session. If nothing appears, confirm your version first, because v2.1.257 is the minimum for this behavior.